How long does it take a newsroom employee to finish a Claude course? A developer at a daily newspaper wants to compute it, but some journalists began their courses on the older course site, and she plans to collect those start dates by hand in a spreadsheet.

The spreadsheet isn't needed. Every Claude Academy enrollment that the Admin API returns has `created_at`, the UTC time when the member first enrolled. For an enrollment that came from Skilljar, the former course site, `created_at` holds the date from Skilljar.

She can therefore use `created_at` as the start for both groups and `status.completed_at` as the end. The end value exists only when `status.type` is `completed`, and it can be `null` if the date isn't known, so those enrollments have to be left out of the average.